**Do I need `jq` installed to grab the ID after creating something with `ant`?**

No, the `ant` CLI can do it with two global flags. `--transform id` selects the `id` field of the response with a GJSON path, and `--raw-output` prints that string without JSON quotes, much as `jq -r` would. This example creates an agent (a beta resource) and stores its ID:

```bash
AGENT_ID=$(ant beta:agents create \
  --name "My Agent" \
  --model '{id: claude-opus-5-6}' \
  --transform id --raw-output)
```

Don't substitute `--format raw`, which is a separate option that prints the response body's raw JSON bytes. Also, if the expression matches nothing, the command exits with code 1 even though the resource has been created.